If I tell Claude at the start of meeting prep that my CRM isn't hooked up, I assume it still goes and checks anyway. Is that right?

Yes. In Anthropic's Claude for Financial Advisors plugin, the `/pre-meeting` skill instructs Claude not to let an advisor's statement settle the matter, whether the advisor says one system isn't connected or that none is. The skill's reasoning is that advisors have usually forgotten what they connected during onboarding. Claude looks for the tools of every data source before naming any of them as not connected. When one really is missing, Claude reports that as something it found by looking, rather than repeating it as something the advisor said.